# How to set up Claude Code manually on Google Cloud's Agent Platform

Google Cloud's Agent Platform, formerly Vertex AI, is the Google-managed way to use Claude through a GCP project. Manual setup replaces the login wizard with environment variables, which suits CI or a scripted rollout. These steps assume that the Agent Platform API is already enabled in the project.

**Request the models.** Open Model Garden at https://console.cloud.google.com/vertex-ai/model-garden, search for "Claude", and request access to each model you want, for example Claude Sonnet 4.6. Allow time for this step, because approval may take 24-48 hours.

**Provide credentials.** Claude Code relies on standard Google Cloud authentication. X.509 certificate-based Workload Identity Federation is also supported, through the same Application Default Credentials chain. To use it, point `GOOGLE_APPLICATION_CREDENTIALS` at the path of your credential configuration file.

**Turn on the integration.** In Bash or Zsh, export three variables and put your own project ID in the last one:

```bash
export CLAUDE_CODE_USE_VERTEX=1
export CLOUD_ML_REGION=global
export ANTHROPIC_VERTEX_PROJECT_ID=YOUR-PROJECT-ID

# Optional: override the endpoint URL
# export ANTHROPIC_VERTEX_BASE_URL=https://aiplatform.googleapis.com/v1
```

The commented line is optional. `ANTHROPIC_VERTEX_BASE_URL` overrides the endpoint URL when you use a custom endpoint or a gateway.

**Check the project ID.** `ANTHROPIC_VERTEX_PROJECT_ID` decides which project Claude Code addresses its requests to. A different project in `GCLOUD_PROJECT`, in `GOOGLE_CLOUD_PROJECT`, or inside the credential file that `GOOGLE_APPLICATION_CREDENTIALS` references does not change the destination.